The **Runs code** marker is a warning in the Claude for Government admin portal. It appears in the upload preview that an administrator sees after dropping a file into **Add plugins** on the **Plugins** card, under **Settings > Config**. A marked plugin can run code on the member's machine, for example through hooks (actions set to run automatically at defined points in a session) or through an MCP server. The marker does not go away once the upload is finished, because the plugin's row on the **Plugins** card keeps it.